# Setup token or connect token: how the two MCP tunnel leaks differ

Claude Enterprise MCP tunnels have two kinds of token, and a leak of each creates a different risk.

| | Connect token | Setup token |
|---|---|---|
| What a holder can do | Could take requests meant for the organization's MCP servers | Add or revoke a certificate authority (CA) until the token is revoked |
| Where the Owner finds it | **Connect tokens** | **Setup tokens** |
| After the revoke | Each cluster or host using it is disconnected until it gets a new one | A CA that the holder added stays active |

In both cases an Owner begins immediately on the tunnel's page. The token is identified by its partial **Token** value, and **Revoke** is in its three-dot menu.

A setup token's power over CAs can affect traffic directly. Once a CA is revoked, requests fail immediately on any install still using it. They keep failing until an Owner adds that CA again or the engineer replaces it. Adding it again is ruled out whenever its key could be exposed.

The kind of token also sets the order of repairs. Suppose the Owner's check of certificates and tokens finds nothing unknown, but the organization's own CA has been revoked. Calls fail until the CA is replaced. If the leaked credential was a connect token, new connect tokens are deployed first, and only then does the engineer follow the procedure for a revoked CA. An unknown certificate or token takes precedence over this case and leads to the compromised MCP tunnel procedure.